25,000 characters is the default response cap that Anthropic's mcp-builder skill suggests for MCP tools in its SDK v2 guide for Node/TypeScript servers. Checking some earlier, intermediate value against that number is not enough, since pretty-printing and the pagination fields of the page add characters. The check belongs on the final text that the tool sends, as in the guide's comparison below, where `result.text` is the rendered output and the cap is a constant named `CHARACTER_LIMIT`.

```typescript
result.text.length > CHARACTER_LIMIT
```